**Can I grant write on `acme/*` but keep `acme/billing` read-only in one Bundle?**

*Here's what I wanted to send to Update Bundle Repositories in the Claude Tag API:*

```json
{"repositories": ["acme/*"], "read_only_repositories": ["acme/billing"]}
```

The API refuses that body. The read-only list can't name a repository that the write access list in the same request covers, and `acme/*` covers every repository that the GitHub App reaches in `acme`. A related rule bars the write access list from holding `owner/*` together with a repository of that owner, so `["acme/*", "acme/api"]` fails too.

A refusal applies to the whole request. If any entry is rejected, nothing gets stored, including the valid entries. This API is in beta for Claude Enterprise organizations only.